Two designs were put forward for delivering Agent Skills (directories of workflow instructions for an agent) over the Model Context Protocol (MCP). One reuses the Resources primitive that MCP already has, and it is the design of SEP-2640, the Skills Extension, created 2026-04-23 and now Final. The other makes skills a first-class primitive of the protocol. That second design is SEP-2076, which SEP-2640 lists among its references as the alternative approach.